# Code Review: Committing a Team Config for Claude Code Agent Teams

**Proposed change.** The project uses agent teams, Claude Code's experimental multi-session feature (off by default, enabled with `CLAUDE_CODE_EXPERIMENTAL_AGENT_TEAMS=1`). The author wants the same roles every time and copied a live config into the repository:

```bash
mkdir -p .claude/teams
cp ~/.claude/teams/session-1a2b3c4d/config.json .claude/teams/teams.json
```

**Review: changes requested.**

1. *The copy has no effect.* Team config has no project-level equivalent. Claude treats `.claude/teams/teams.json` as an ordinary file, not as configuration.

2. *The contents are runtime state.* Claude Code generates `config.json` at session startup and keeps values such as session IDs and tmux pane IDs in it. Nobody should create or edit it by hand. Its `members` array records each member's name and agent ID so that teammates can discover one another. The lead, which is the main session, always appears with agent type `team-lead`, while a teammate's entry shows whichever built-in type or subagent definition the lead named, or no type field at all.

3. *The path belongs to one session.* The team name is `session-` plus the first eight characters of the session ID, and the directory is removed when the lead's session exits normally. The task list in `~/.claude/tasks/{team-name}/` stays on disk afterward, with retention set by `cleanupPeriodDays`.

4. *No file is needed to start a team.* With agent teams enabled, a teammate launches whenever Claude calls the Agent tool with a `name`, unless the call is a fork or passes `isolation` itself. No confirmation prompt appears.

**Suggested fix.** Drop the copied file, define each reusable role as a subagent definition, and name it when asking for a teammate:

```text
Spawn a teammate using the security-reviewer agent type to audit the auth module.
```